**The `first-run` Skill in Anthropic's Computer-Use Demo**

Anthropic's claude-quickstarts repository on GitHub contains a demo called computer-use-best-practices, a macOS-only reference implementation of an agent that can operate a browser or the desktop. Inside it, at `computer-use-best-practices/.claude/skills/first-run/SKILL.md`, is a skill named `first-run`: a written set of instructions that Claude follows to take a newcomer through their first agent run. The run has three parts: a check of the environment, a single safe task done only in a browser, and a look at the result in the trajectory viewer.

The skill sets a teaching goal. Claude is told to keep a conversational tone and to stop for the user's confirmation between phases, since the aim is for the user to understand what each step does and not only to see the commands succeed. For that reason it opens with a short orientation in which Claude says that it will check the setup, run a task that leaves the mouse and keyboard alone, and then show what the model saw.

The middle phase runs `python -m computer_use` with `CU_ENABLE_COMPUTER_USE_TOOLS=false`, using only the headless browser tool, so nothing moves on the user's screen. The model is asked to visit https://en.wikipedia.org/wiki/Special:Random three times, take a screenshot on each visit, and summarize what it saw.

The trajectory viewer, which shows a recorded run, is then started:

```bash
python -m streamlit run dev_ui/trajectory_viewer/app.py
```

There the user selects the newest run in the sidebar, opens the System prompt section to read exactly what the model was told, and scrolls turn by turn through inline screenshots.

At the close, Claude offers a choice between trying the desktop tool and exploring the dev UIs, and refers the user to the "Configuration" and "Effective caching and context pruning" sections of `README.md` for the deeper material.